A dashboard column labeled "last successful sync" would be wrong if it showed a plugin marketplace's raw sync timestamp. A failed attempt sets that timestamp too, and a connected repository that has never synchronized displays the marketplace's creation time there. A column labeled "commit in use by members" carries a similar risk, because the served versions may come from a different commit than the one last read. In the Claude Enterprise Plugins API the fields concerned are `last_sync_ended_at` and `last_sync_read_sha`; the outcome itself is in `sync_status`.